A detection rule that counts Security posture activities should count each activity once, even if your security information and event management (SIEM) system holds more than one copy of it. Remove duplicates first and count afterward. For activities that come from the Compliance API Activity Feed, the field to deduplicate on is `id`.